A user's files, the network and other programs are all within reach of Python that Claude writes and executes inside TouchDesigner, and that execution happens on the user's own computer. The caution applies to any project the user permits, since Claude receives full control of it. This warning appears in the Claude marketplace listing for the TouchDesigner plugin, which says: "Claude gets full control of the project you allow."